**Which Claude Platform on AWS actions does CloudTrail treat as Management events, and what's the logic behind the grouping?**

CloudTrail classifies each action as either a Management event, meaning a control-plane operation, or a Data event, meaning a high-volume data-plane operation. The Management side has two groups.

Vault and webhook actions are there because they hold secrets, namely vault credentials and webhook signing secrets, and so benefit from default-on audit logging.

Workspace, external key, telemetry destination, compliance and rate limit increase request actions are there because they are organization-scoped control-plane operations. Examples include `CreateWorkspace`, `RegisterKey`, `UpdateAccountTelemetryDestination`, `ListComplianceActivities` and `CreateAccountRateLimitIncreaseRequest`.

Any action outside these two groups is a Data event, including inference, batch, model, file, skill, user profile, and usage and cost actions.